**What happens when a worker calls a tool it doesn't have**

A call to an unrecognized tool is answered with an error, not ignored, in Anthropic's Python orchestration mode example for the Claude API. Workers there know only `bash` and `report_findings`, and any other name falls to the default case:

```python
case _:
    output, is_error = f"unknown tool: {block.name}", True
```

That answer is tagged with the call's `block.id` like every other one. If no report was filed during the turn, all answers travel back together:

```python
messages.append({"role": "user", "content": tool_results})
```

Each item in that list is a `tool_result` block.